**Q: I assumed Sonnet 5.5 and Opus 5.5 landed in ClaudeForFoundationModels in the same release. I'm on 0.2.1, which has Opus 5.5, so Sonnet 5.5 is in there too, right?**

No, the two models arrived in separate releases of ClaudeForFoundationModels (the anthropics/ClaudeForFoundationModels repository). The model `claude-sonnet-5-5` was added in version 0.2.2, released on 2026-09-28. Version 0.2.1 came out six days earlier, on 2026-09-22, and its one listed feature was the addition of `claude-opus-5-5`.

Your version is therefore one release short: 0.2.2 is the one that introduced `claude-sonnet-5-5`. If you later see Sonnet 5.6 mentioned, that is a different model, added in version 0.2.4 on 2026-12-21.